Before Claude sends something or changes something in your own tools, look it over, because the action will carry your name. This caution applies to a direct message (DM) with Claude in Claude Tag. The DM is where Claude has access to your calendar, email, and files, and it gets that access by running on your personal Claude account with the connectors you have set up to those tools.